Redacting a memory version in a Claude Managed Agents memory store is a `POST` to `/v1/memory_stores/{id}/memory_versions/{id}/redact`, and Claude Platform on AWS checks it against `UpdateMemoryStore`. Creating, updating or deleting an individual memory is checked against that IAM action too. To find the version first, a caller lists memory versions or memories using `GetMemoryStore`; `ListMemoryStores` does not cover those listings. Removing the whole store with `DELETE /v1/memory_stores/{id}` is the sole job of `DeleteMemoryStore`.